**Q: We've got several proposals going at once and I keep losing track of what's left. A colleague told me that with AutoRFP.ai connected, I can just ask Claude which questions nobody has answered yet. Is she right?**

She is. According to AutoRFP.ai's Claude marketplace listing, the connector lets you list the questions still waiting on answers. You can also take a wider view and ask Claude what's outstanding across your current RFP (request for proposal) projects. If you then need material for one of those open questions, you can search every record in your content library. All of this happens without leaving the conversation with Claude. An AutoRFP.ai account is required to use the connector.